**Claude docs and sheets shared with "Anyone with the link"**

Docs and sheets in Claude have their own sign-in rules under "Anyone with the link." Most docs created after 4 PM PT on December 14, 2026 open without a Claude account or sign-in. Older docs and all sheets open only for people signed in to Claude. Link access to a doc or sheet is view-only, and visitors who aren't signed in won't see comments, charts, diagrams, or some other parts.